**A chat task that outlasts the user's access**

Claude may keep working on a chat task after the person who started it has lost access because of their network address. The task can run for as long as 24 hours, and from an unlisted address the person can neither open that chat nor control it. This happens in Claude Enterprise organizations when the IP allowlist (beta) blocks a user in the middle of a task.